A developer working on an interactive fiction game opens a saved conversation from her latest eval round and finds one long wall of text, with no clear boundary between the player's lines and Claude's replies. She wants a quick way to tell whether transcripts are being saved in the right shape.

The eval hill-climbing workflow in the claude-api skill (`/claude-api hillclimb`) includes a spot-check for traces, the stored transcripts of each case. What to look for depends on the report builder. With the full viewer, `build-report.mjs`, she opens one transcript in `report.html` and confirms that it renders as distinct turn cards; a single text blob fails the check. With the lite builder, `build-report-lite.mjs`, she follows a link to a trace file and confirms that it is a JSON list of `{role, content}` turns.